The `file` parameter of `client.files.upload()` accepts four kinds of value in the Anthropic TypeScript SDK:

* a web `File` instance
* an `fs.ReadStream`, which Node's `fs.createReadStream()` returns
* whatever the `toFile` helper returns
* a `Response` from the built-in `fetch`

The last form uploads content that lives at a URL:

```typescript
await client.files.upload({
  file: await fetch("https://somesite/file")
});
```

A stream has no content type, so the SDK sends it as `application/octet-stream` unless a `type` is set through `toFile`.